**Q: Since `subject_prefix` takes a trailing asterisk, I assumed I could write `"env": "prod-*"` under `claims` in my Workload Identity Federation rule, and do the same for `audience`. Right?**

No, on Claude Platform both of those matchers compare exact strings. In `claims`, each key names a top-level claim of the JWT and each value is the precise string that the claim must equal, so `"env": "prod-eu"` passes only when `env` is `prod-eu`.

`audience` is equally strict: the JWT's `aud` claim must contain the exact string you set. When `aud` is an array, a single element that matches exactly satisfies the check.

A prefix test on a claim other than `sub` belongs in `condition`, a Common Expression Language (CEL) expression such as `claims.env.startsWith("prod-")`. CEL conditions are security boundaries, so use exact static matchers when they can express the constraint.